**Enterprise Admin API keys and plugin changes**

An Enterprise Admin API key with the `write:plugins` scope is the credential for modifying plugins through the Admin API's Plugins API. It is needed to create, change or delete a plugin, to alter a plugin's installation settings, and to alter a plugin marketplace's settings. A Claude Enterprise Compliance Access Key is the wrong credential for these operations: with `read:compliance_org_data`, and while the Compliance API is on, it calls the read endpoints.